A release coordinator is asking Claude to add a new milestone in TestDino and has to say what kind it is. He is unsure whether the kind should be sent as it is displayed or in some plainer spelling.

The testdino-releases skill, part of the TestDino plugin in anthropics/claude-plugins-community, answers this in its notes on the `type` parameter of the release tools. The parameter accepts either the display form or the canonical form, so both spellings are allowed. The skill adds a preference, saying that "canonical lowercase values are safest." For the coordinator's request, which goes through `create_release`, the canonical value in lowercase is therefore the better thing to send as `type`. The display form remains an accepted input, but it is not the one the skill calls safest.